The Framer plugin for Claude, which is used to design, update and publish Framer websites from a chat, provides nine tools. Its Claude marketplace listing names them in this order: `exec`, `open_project`, `read_docs`, `view_image`, `list_workspaces`, `list_projects`, `create_upload_url`, `create_project` and `submit_feedback`.